`passWord`, with a capital W, is the key name for the meeting passcode in the Zoom Meeting SDK's Web Client View, the CDN-based web view that uses `ZoomMtg.*`. The Meeting SDK triage intake in the Zoom plugin for Claude asks for the developer's `passcode` / `password` value, and for Web Client View it says to confirm that the developer used the `passWord` key name.